Substantial impairment is the test for a buyer under an installment contract, as Anthropic's claude-for-legal repository describes Uniform Commercial Code (U.C.C.) § 2-612. Rejecting one nonconforming installment requires a defect that substantially impairs that installment's value and cannot be cured, while declaring the entire contract breached requires substantial impairment of the whole contract's value. The § 2-601 perfect-tender rule, by contrast, fits single-delivery goods contracts cleanly and installment contracts poorly. This account of the two provisions comes from the drafting rules of the `/demand-draft` skill in the litigation-legal plugin.